# Decision guide: which thinking setting for which Claude model (Go SDK)

The Anthropic Go SDK configures Claude's internal reasoning with the `Thinking` field on `anthropic.MessageNewParams`. Two ways of enabling it exist. In adaptive thinking, Claude judges for itself when reasoning is needed and how much. In budget-based thinking, the request fixes a token budget with `anthropic.ThinkingConfigParamOfEnabled(N)`. The model determines the choice.

| Model | Mode to use | Budget-based thinking |
|---|---|---|
| Fable 5/5.1/5.2, Mythos 5/5.1/5.2 | Adaptive | Removed, returns a 400 |
| Opus 4.7+, Sonnet 5+ | Adaptive | Removed, returns a 400 |
| Opus 4.6, Sonnet 4.6 | Adaptive | Deprecated |
| Older models | Budget-based | Use it |

**Is the model Claude 4.6 or later?** Choose adaptive thinking, the recommended mode, and use the `effort` parameter to balance cost and quality.

**Is it an older model?** Call `anthropic.ThinkingConfigParamOfEnabled(N)`. The minimum for N is 1024, and N has to stay below `MaxTokens`.

**Can the field be left unset?** That depends on the version. Claude Opus 5 has thinking on by default, so omitting `Thinking` runs adaptive thinking exactly as the adaptive union would. Opus 4.8 and Opus 4.7 behave differently: without the field they do not think, so code for them has to send the adaptive union, which also works on Claude Opus 5:

```go
adaptive := anthropic.ThinkingConfigAdaptiveParam{Display: anthropic.ThinkingConfigAdaptiveDisplaySummarized}
thinking := anthropic.ThinkingConfigParamUnion{OfAdaptive: &adaptive}
```

The `thinking` value is then assigned to the `Thinking` field of the request.